No undo exists for two of the choices an administrator may make about a session after risk detection flags a Claude Managed Agents agent. One of them retires a session in place of updating its tools and may take its files with it; that is an archive. The other clears a flag judged to be mistaken, and that is a dismissal, made with **Dismiss session**.